Tomás trains new hires on a bank's research desk and is writing a one-page cheat sheet for the credit-data add-on his team uses with Claude. He wants to tell trainees how many functions it offers and give them a simple way to sort them in their heads.

For the Fitch Solutions plugin in the Claude marketplace, the count is 18 tools, and every tool name carries one of two prefixes. Eight names start with `rdr-`, such as `rdr-get-ratings` and `rdr-ask-research`. Ten names start with `cs-`, such as `cs-get-companies` and `cs-get-event-risk`. Eight plus ten accounts for all 18. The listing does not keep the groups in two clean blocks: five `rdr-` tools come first, then the ten `cs-` tools, then three more `rdr-` tools. Tomás therefore regroups them by prefix on his sheet.